While refactoring a camera-gear advisor, a Python developer wants shared settings for chatting and for condensing old discussion, and needs to know which arguments differ.

In the keep-tail compaction pattern on the Claude API (beta; older turns summarized, recent turns kept verbatim), both calls go through `client.beta.messages.create` with an identical `model`, `system=SYSTEM` and beta:

```python
from anthropic.types.beta import BetaMessageParam

history: list[BetaMessageParam] = []
history.append({"role": "user", "content": question})
response = client.beta.messages.create(
    model="claude-opus-5-6",
    max_tokens=8192,
    system=SYSTEM,
    betas=["compact-2026-09-04"],
    messages=history,
)
history.append({"role": "assistant", "content": response.content})

# Later, once the history has been split into older and recent:
summary = client.beta.messages.create(
    model="claude-opus-5-6",
    max_tokens=16000,
    system=SYSTEM,
    betas=["compact-2026-09-04"],
    messages=older,
    compaction={"type": "summarize"},
)
```

An ordinary turn allows 8192 output tokens, sends the whole history and stores the complete `response.content`. The compaction call raises `max_tokens` to 16000, sends only the older messages and adds the `compaction` argument.